The attach-time check is a second look that Anthropic takes at an Amazon S3 bucket that no workspace uses yet. In Enterprise Frontier Safeguards (beta), you activate a customer-owned storage bucket and later attach it to a workspace with the Admin API. Anthropic checks the bucket again at that later point, and it refuses the attach if the bucket's default encryption key changed after activation.